# Planning Note: Discussion Outputs in the MCP Enterprise Interest Group Charter

The Enterprise Interest Group (Enterprise IG) of the Model Context Protocol (MCP) community filed its initial charter on 2026-04-13. The charter lists four discussion outputs, each with the status Planned.

| Output | Target |
| - | - |
| Enterprise Pain Points Catalog | Q2 2026 |
| Healthcare & Compliance Use Cases (PHI, BAA) | Q3 2026 |
| Enterprise Auth Requirements (input to Authorization IG) | Q3 2026 |
| Gateway Deployment Patterns Document | Q3 2026 |

The catalog has the earliest target, and its subject is a standing part of the group's meeting. The Working Session runs monthly for 60 minutes and is used for pain point cataloging, discussion of use cases and cross-group coordination. The group is also on Discord in the #enterprise-ig channel.

Some of these subjects are shared with neighboring Interest Groups. Gateway and proxy behavior patterns are an area of direct overlap with the Gateways IG. The two groups split it by perspective: the Enterprise IG supplies the context of how enterprises deploy, and the Gateways IG concentrates on technical gateway specifications.

Compliance is shared with a different neighbor. The Financial Services IG, known as the FS-IG, has overlapping concerns in compliance, audit and regulated environments. Where it is appropriate, the two groups coordinate cross-posting and joint sessions.